**Q: I've been doing security for years, and my rule of thumb is that we have a few weeks after a patch goes public before anyone turns it into a working attack. Does that still hold?**

Anthropic says it does not. In its description of the "Cyber at the Frontier, Level 1: Defend at the Speed of AI" workshop, Anthropic states that the time from a public patch to a working attack has dropped from weeks to hours. The same description says that attackers now run AI agents. The workshop covers both points in its first part, "See what changed," which looks at how attackers use AI agents today and why the patch window is now measured in hours.